One early step on Claude Platform enables the Compliance API for a whole organization yet changes no workspace's safeguards status. Backing out of it later isn't something the organization can do by itself, and the request has to go to its Anthropic account team. An admin should weigh both points beforehand. The step is getting access to Enterprise Frontier Safeguards (EFS), which is in beta, and EFS remains off in all workspaces when it's done.